Splitting staff usage and customer requests into different workspaces falls short when a company offers Enterprise Frontier Safeguards (EFS) on Claude Platform. The company's own use of Claude belongs in a second organization, apart from the one handling customer traffic. Ahead of accepting the EFS terms, the admin reads up on what can block EFS there. The Verification Portal (portal.anthropic.com) can then create it or link an existing one, irreversibly. This second organization is known as the internal organization.